Only one input is mandatory for a bond relative value analysis with the LSEG Financial Analytics Plugin: an identifier for each bond, in ISIN, RIC or CUSIP form. The user may also name a benchmark bond to compare against and may set a valuation date, with today used when no date is given. Claude is instructed to ask for these inputs by the plugin's `/analyze-bond-rv` command, whose argument hint reads `<ISIN, RIC, or CUSIP> [vs benchmark]`.